Quiz questions for a pub-trivia game come from an agent that reads fan wikis, and some episode guides run on seemingly forever. The developer has started writing a scraper that chops pages down before the agent sees them.

Claude Managed Agents has a setting for this on its page-reading tool. `max_content_tokens` applies only to `web_fetch` and takes a positive integer that caps how much fetched text enters the agent's context. It goes on the tool's entry in the `configs` array of `agent_toolset_20260401`:

```json
{
  "type": "web_fetch",
  "name": "web_fetch",
  "enabled": true,
  "max_content_tokens": 50000
}
```

The cap covers text only. Binary content, such as a PDF script linked from a wiki, is not capped. A developer who edits the agent in the Console sets this value in the agent's Raw view.